# Worked Example: A Baseline for an Athlete Meal-Plan Prompt

This example comes from Claude Academy's course Claude with Google Cloud's Vertex AI and follows a prompt from first draft to first score.

**Goal.** The prompt should generate a one-day meal plan for an athlete from physical characteristics and requirements. A sample input is a height of 180cm, a weight of 75kg, the goal "maintain weight and improve power", and lactose intolerance.

**First draft.** The prompt asks one question and lists the inputs, with a placeholder for each value:

```
What should this person eat?

- Height: {prompt_inputs["height"]}
- Weight: {prompt_inputs["weight"]}
- Goal: {prompt_inputs["goal"]}
- Dietary restrictions: {prompt_inputs["restrictions"]}
```

The draft is basic on purpose and will likely produce poor results. A simple opening attempt is the right one even when you know it is weak, because it supplies a baseline, a clear reference point to improve from.

**Criteria.** A good answer should contain a daily caloric total, a macronutrient breakdown, and meals with exact foods, portions and timing. Specific criteria like these help the evaluation model, the model that grades the outputs, score consistently, and they give you clear targets.

**Result.** Over 50 test cases, the draft averaged 2.3 out of 10 with a 0.0 percent pass rate. The course calls that score perfect for a starting point, since it leaves plenty of room to demonstrate improvement.

**Report.** An evaluation report typically offers three kinds of detail: individual test case results showing exactly what the model produced, a scoring breakdown explaining why certain outputs scored poorly, and reasoning that says what is missing or incorrect.